Staff at a coworking-space operator see a badge beside each instruction folder saying whether the company wrote it or Anthropic supplied it. After an update, the badge prints curly braces and quotation marks where a single word used to be.

The badge displays the `source` field of an Agent Skill, and that field's type depends on whether the request carries the `skills-2025-10-02` header. Under the beta header, the Skills API sends a plain string, either `"custom"` or `"anthropic"`. Without it, `source` is an object:

```json
{"type": "custom"}
```

The fix is to read `source.type` and stop treating `source` itself as text. The developer should also revisit any branch that matched `"anthropic"`, because the example catalog value in the current API is `"anthropic_example"`.